`scverse_qc_guidelines.md` is a reference document inside the single-cell-rna-qc skill, which belongs to the bio-research plugin in Anthropic's knowledge-work-plugins repository on GitHub. Titled "scverse Quality Control Guidelines", it gives detailed information on quality control best practices for single-cell RNA-seq data and follows the recommendations of the scverse ecosystem. Its topics include per-cell quality metrics, the rationale for filtering by median absolute deviation (MAD), and how to interpret quality control plots.